**Decision guide: three questions before an 8D leaves the plant**

Claude for Manufacturing is a plugin whose root-cause-capa skill drafts 8D reports. An 8D records an investigation in eight disciplines, D1 to D8, and D7 is the one that prevents recurrence. The skill's instructions to Claude settle the following three decisions.

**1. Did the recurrence check find a prior CAPA that failed?**
A CAPA is a corrective and preventive action.
- If no failed CAPA was found, D7 states the system-level change that keeps the class of problem from returning.
- If one was found, D7 carries an extra requirement. In the skill's words, "D7 must address why the earlier fix did not hold", and simply restating that fix is ruled out.

**2. Which template holds the report?**
The answer is the plant's own 8D template or the customer's own. The skill tells Claude to use the one captured during `onboarding`, the plugin's setup skill. The reason is the document's destination: an 8D is sent to a customer and is measured against a contractual format.

**3. Should the report be given the house look?**
It should not. The plugin's shared `artifact-style.md` file governs this point, and the root-cause-capa skill applies it by telling Claude never to restyle a controlled document, such as an 8D, into the house look. The skill's reasoning is that added styling would not improve the document and would in fact make it wrong.

Questions 2 and 3 concern the form of the report and apply to every 8D the skill drafts. The extra requirement in question 1 applies only where a failed prior CAPA was found.